# Rollout checklist: Claude Desktop on 3P on proxied Linux machines

This checklist assumes a proxy pinned in `/etc/claude-desktop/managed-settings.json`, which requires Claude Desktop 1.44121.1 or later:

```json
{
  "egressProxyUrl": "http://proxy.example.com:8080"
}
```

The pinned value becomes the app proxy, the one used for connections that the app makes itself. Verify each of these routes before rollout.

- [ ] **Task commands.** Commands in the sandboxed shell of tasks connect directly on Linux. This differs from macOS and Windows, where they follow the pinned key or, without one, the OS proxy settings.
- [ ] **Sandbox update checks.** The sandbox virtual machine checks for its own updates over a direct connection, and `allowedEgressHosts` places no limit on those checks.
- [ ] **App updates.** Configure the proxy in your package manager, whose settings govern the update check and download on Linux.
- [ ] **Git in local Code sessions.** On 20.24353.0 or later, the HTTP and HTTPS fetches and pushes that the app itself performs use the pinned key. Review any Claude Code managed settings, since they win over the key.
- [ ] **OpenTelemetry.** Make your collector reachable on two routes. The app exports its own events through the app proxy, and Claude Code metrics and logs use the single proxy resolved for inference.
- [ ] **Browser sign-in pages.** A page that opens in the system browser uses the browser's proxy settings, which usually mirror the OS. Pin them with a browser policy (the Chrome or Edge `ProxySettings` policy is one example) or the device's network profile.